**Our helper lowercases every string before it builds a request. Any risk for project tag filters?**

Yes. Project tag values are case-sensitive in Usage and Cost Analytics API filters (beta header `analytics-usage-cost-2026-08-24`). If projects carry the value `Platform` and your helper sends `platform`, the cases differ and the report can come back with no rows. Pass the value through with the same capitalization that the tag value has. Should the report stay empty once the case matches, look at the tag key next: a value on a key that your organization hasn't created matches nothing either.